`zoom.startMeeting`, a method in the Zoom Meeting SDK React Native wrapper (`@zoom/meetingsdk-react-native`), takes a token called a ZAK in its `zoomAccessToken` field. The start-meeting example in the Zoom partner-built plugin, kept in Anthropic's knowledge-work-plugins GitHub repository, notes what happens when that token is bad: a missing or expired ZAK returns a native start failure code.

```tsx
await zoom.startMeeting({
  userName: 'host-name',
  meetingNumber: '123456789',
  zoomAccessToken: '<ZAK>',
});
```

The values are placeholders, and `zoom` comes from calling `useZoom()`.